**Porting note: one summarizer, an older model and a newer one**

A team maintains a Python summarizer that feeds documents of unknown length to the Claude Messages API. Until now it targeted a model released before Claude 4.5. The port moves it to `claude-opus-5-6`. The requests do not enable Resumable Messages, a beta feature with separate steps for this stop reason.

*What stays the same.* The summarizer never works out the exact size of its input. It asks for a generous `max_tokens` and relies on the stop reason `model_context_window_exceeded`, which reports that the model's context window filled before `max_tokens` was spent. Such a response is usable, though the window limited its length.

*What changes.* On the older model, the value had to be switched on with the beta header `model-context-window-exceeded-2025-08-26`. From Claude 4.5 onward, the API can return it without the header. Any code path still pointed at a pre-4.5 model must keep sending the header.

*The ported call:*

```python
import anthropic

client = anthropic.Anthropic()

def summarize(document):
    response = client.beta.messages.create(
        model="claude-opus-5-6",
        max_tokens=20000,
        messages=[{"role": "user", "content": f"Summarize in full detail:\n{document}"}],
    )
    text = next((b.text for b in response.content if b.type == "text"), "")
    if response.stop_reason == "model_context_window_exceeded":
        text += "\n[Limited by the context window]"
    return text
```

*Why 20000.* The Anthropic Python SDK requires streaming once `max_tokens` passes roughly 21k, and this function doesn't stream. Raising the number beyond that point means converting the call to a streaming one.

*Still to handle.* A response can also stop at `max_tokens`, which is a separate value and needs its own truncation notice.